**I heard Legal Soft cut its interviewing staff after adopting micro1. Surely it had to screen fewer candidates as a result?**

No. According to Anthropic's micro1 case study, Legal Soft kept its volume at 10,000 monthly candidate screenings while shrinking its interviewing team from 33 people to 12, which the case study describes as 64% less staff time. micro1 is the Claude-powered AI interviewing platform Legal Soft implemented. The case study also reports that the change improved Legal Soft's EBITDA margins by 30% and saved over $400,000 annually in recruitment costs.